A platform engineer at a retail company looks after dozens of separate codebases. Her developers already use an AI coding tool for small fixes, and now they want it to take on long jobs, changes that span several repositories, and many tasks at once. She needs to know how other teams handle that growth.

The Claude Code topic area at Code with Claude Tokyo covers exactly this: how teams run Claude Code at scale. Anthropic scheduled the event for 10 June 2026, and its page named four subjects for this area. These are long-horizon tasks (work that runs over an extended stretch), multi-repo work (work across more than one repository), parallel agents (several agents working at the same time), and the infrastructure around them. The other two topic areas were Research and Claude Platform.